You finish setup, send a first request to Claude Models on Google Cloud (Anthropic managed), open the Claude Console to see it counted, and find nothing there. This is a known situation during account setup for the Anthropic-run Claude API on Google Cloud projects. Reporting can lag by a few minutes, so a short wait is the remedy when the Usage page has no data yet.